**What every MCP request says about its client**

Each request in Model Context Protocol (MCP) version 2026-07-28 states which protocol version the client speaks and which capabilities it has. Neither may be omitted, even on a `tools/call`. The version goes under the key `io.modelcontextprotocol/protocolVersion`, for example `"2026-07-28"`, and the capabilities under `io.modelcontextprotocol/clientCapabilities`. The client's identity, such as its name and version, is a weaker obligation: it should be sent as `io.modelcontextprotocol/clientInfo` unless the client is configured otherwise. All three keys belong to the request's `_meta` field.